**Same bad file, two outcomes for members**

Imagine one commit to a Claude Enterprise marketplace repository that adds an unscannable file to two plugins, one long established and one brand new, while content scanning is turned on. Members keep using the established plugin at its current served version, provided the synchronization detects the problem and skips that update. They cannot get the new plugin at all: it does land in storage, but it is held back because its content scan finishes in the `errored` state. Both results come from how plugin marketplace synchronization handles files the scan cannot check.